**Case study: append-only code, a gateway and a 400 on Claude Haiku 5.5**

An engineer was asked to prepare a support assistant for Claude Haiku 5.5 on the Claude API. The model has preserved thinking, so every `thinking` block it returns is signed against the system prompt, tools and messages that preceded it, and a replayed block must still match them.

The repository answered part of the scope. Its request builder only appended to `messages`, and the system prompt was a constant. Yet the team's staging logs showed 400 errors on later turns, which is the API's default response when it enforces the check and finds a mismatched block.

The code could not explain this, so the engineer did what the migration prescribes for gaps in scope, quality bar or baseline: read the request and the repository first, then ask the person who owns the harness. The owner named two things that lived outside the repository. All traffic passed through a company proxy, and some conversations referred to a URL whose content was replaced from time to time. Either can change what the check compares while the application code stays untouched, so both count as indirect edits and both entered the scope.

Confirming the cause needed real request bodies. The engineer could not collect them alone, because captures, the choice of a test slice and every live replay depend on the owner's involvement or approval. The owner approved a capture on both sides of the proxy. It showed the proxy adding a timestamp to the system prompt, and only the owner could say whether that was deliberate. It was not, and the timestamp was removed.